**Which Claude marketplace listing uses the term "CRMx"?**

That is the Day AI listing. Its tagline in the Claude marketplace on claude.com reads: "Know everything about your prospects & customers with CRMx". The listing goes on to describe Day AI as an AI-Native CRM (customer relationship management system) that transforms emails, chats and meetings into richly-structured CRM data. It includes an "Add to Claude" button and presents a Connector that gives Claude direct access to a user's customer data in Day AI.